To keep a Claude API key private in a Python project, the key can live in a `.env` file instead of appearing in the code. Two lines load that file:

```python
from dotenv import load_dotenv
load_dotenv()
```

The Claude Cookbook guide "Summarization with Claude", published August 7, 2024, offers this as the alternative to assigning the key directly to an `api_key` variable. In that guide's setup code, `import anthropic` brings in the Python SDK and `client = anthropic.Anthropic(api_key=api_key)` creates the client.